**Two `allowed_hosts` entries for one whole site**

`allowed_hosts` in a `limited` Claude Managed Agents (beta) environment needs both the bare domain and the wildcard when an agent requires a site plus all of its subdomains. In every other case, list exact hosts. In Python:

```python
environment = client.beta.environments.create(
    name="support-agent",
    config={
        "type": "cloud",
        "networking": {
            "type": "limited",
            "allowed_hosts": ["example.com", "*.example.com"],
        },
    },
)
```

Dropping the first entry is easy to miss. With the wildcard alone, a web tool whose `allowed_domains` lists `example.com` passes the session-creation check and then returns nothing from `example.com` itself.